**Q: Our security lead believes the organization's IP allowlist already pins our research preview MCP tunnel's token to approved addresses. Is she correct?**

She isn't. In Claude Enterprise, the organization's IP allowlist doesn't limit where a research preview tunnel's token works, so that token isn't tied to the listed addresses.

Connect tokens are treated differently: the allowlist applies to them. Any install of the MCP tunnel stack that uses a connect token needs an entry in the allowlist. Check this before you migrate from the research preview, because an install that moves to a connect token is subject to a list that the research preview token was never bound by.